Once an import from Claude for Government Web finishes, Claude Desktop lists the user's conversations in the sidebar and places their projects under Projects. Carrying on with an old conversation only takes sending a message, but the first message in each imported conversation makes Claude ask for confirmation. The user answers by selecting Trust and resume.